**A marketplace written to Windows user policy has no effect**

On a Windows device that already has machine policy, Claude Desktop on 3P disregards user policy, so a plugin marketplace list placed in user policy is ignored. The fix is to keep the list in the same registry hive as the other configuration values. Format matters as well: the Windows registry and macOS profiles both take the array in string-encoded form. The setting that carries this list of plugin catalogs is `allowedPluginMarketplaces`.